**Q: My dataset mixes tasks that need Python, JSON and regex answers. How does the grader tell which syntax check to run on each one?**

The test case has to tell it. In code-based grading as taught in the Claude Academy course "Claude with Google Cloud's Vertex AI", every test case in the evaluation dataset specifies its expected output format in a `format` field:

```json
{
    "task": "Create a Python function to validate an AWS IAM username",
    "format": "python"
}
```

The code grader reads that field to choose the matching validator. You don't need to add it by hand. If you generate your dataset with a prompt, add `format` to the example output structure in that dataset generation prompt so the field is included automatically.